**How Claude Code reaches Microsoft Foundry from a GitHub workflow**

Two things have to line up for the Claude Code GitHub Action to run on Microsoft Foundry: the model and the credentials. For the model, choose an ID that corresponds to a Claude deployment in your Foundry resource and pass it with `--model`, as in this example:

```yaml
claude_args: '--model claude-sonnet-5'
```

For credentials, the workflow presents its GitHub-issued OIDC (OpenID Connect) token in the `azure/login` step. After that sign-in, Claude Code finds the credentials by way of the Azure default credential chain.